**Q: Fast way to run ruff or black from an Agent Skill?**

Use `uvx` as a one-off command in the skill's `SKILL.md`. It ships with uv and runs Python packages in isolated environments. Its caching is aggressive, so repeat runs are near-instant.

```bash
uvx ruff@0.8.0 check .
uvx black@24.10.0 .
```

The `@0.8.0` and `@24.10.0` suffixes pin the tool versions, which keeps the commands behaving the same over time.

One catch: `uvx` is not bundled with Python. It requires a separate install, so having Python on a machine doesn't mean `uvx` is there. List it as a prerequisite in `SKILL.md` instead of assuming that the agent's environment has it.